**Q: I've built plenty of business cases, and I'd treat things like happier employees as a footnote under the real dollar savings from AI. Is that how Anthropic ranks them?**

A: No. Anthropic's Enterprise AI Transformation Guide holds that strategic benefits are equally important to financial impact in a return on investment (ROI) framework. It names three examples. The first is faster time-to-market for new products. The second is improved decision quality from better data analysis. The third is enhanced employee satisfaction from eliminating tedious work. In the guide's framework these benefits sit alongside the financial measures, which are hard savings (headcount needs, vendor costs, operational expenses) and productivity gains (time saved, output increased).